**Q: What exactly goes in each entry of a subagent's MCP server list in the TypeScript Agent SDK? A name? A config?**

Either one. Each entry in the `mcpServers` array of an `AgentDefinition` is an `AgentMcpServerSpec`, which describes a single MCP server for the subagent:

```typescript
type AgentMcpServerSpec = string | Record<string, McpServerConfigForProcessTransport>;
```

The string form is the name of a server already configured at local, project or user scope. The record form maps one server name to its config, whose type `McpServerConfigForProcessTransport` is the union `McpStdioServerConfig | McpSSEServerConfig | McpHttpServerConfig | McpSdkServerConfig`.

One caution applies: a server object from `createSdkMcpServer()` goes in the `mcpServers` field of `Options`. SDK v0.3.327 or later ignores that object in the agent's field and emits a warning.